**Will split metadata break Claude Code on our laptops?**

*We're leaning toward the split metadata method for OAuth through our Claude Enterprise MCP tunnel. Some members also sign in to the same MCP server from Claude Code on their own computers. Any conflict?*

Yes, those members would be unable to sign in. Split metadata means that, after the authorization server has a tunnel route, you edit two documents: the authorization server's metadata and the MCP server's. Every client that reads them then receives tunnel hostnames, which accept connections only from Claude, so clients on your own network are locked out.

With clients like that, choose **Tunnel OAuth configuration** instead. It keeps the URLs in a connector setting and leaves both documents unchanged.